Turning a user's 3-section job post into a 7-section one without asking is the error to avoid when a format already exists. The better course has three steps: compare the user's layout with the reference file `job-post-structure.md`, note which sections are absent, and put a single question to the user about adding them or keeping the current format. Claude receives this instruction under the heading "Silently expanding the user's existing format" in gotchas.md, which belongs to the job-post-builder skill of Anthropic's small-business plugin.